"One policy across the board, and those two switched off," reads the ticket for the Claude agent in a brewery's batch-log app. The two in question are fetching web pages and searching the web. The Rust developer has to express both halves of the ticket in a single tool definition.

The agent toolset in Claude Managed Agents (beta) is shaped for this. `.default_config(...)` holds the default, here the `auto` permission policy, and each `.add_config(...)` holds a setting for one tool. All the types come from `anthropic::types::beta::agents`.

```rust
let toolset = BetaManagedAgentsAgentToolset20260401Params::new()
    .default_config(
        BetaManagedAgentsAgentToolsetDefaultConfigParams::new()
            .permission_policy(BetaManagedAgentsPermissionPolicy::auto()),
    )
    .add_config(BetaManagedAgentsWebFetchToolConfigParams::new().enabled(false))
    .add_config(BetaManagedAgentsWebSearchToolConfigParams::new().enabled(false));
let params = AgentCreateParams::builder()
    .name("Batch Log Assistant")
    .model("claude-opus-5-6")
    .build()
    .add_tool(toolset);
```

`.add_tool(toolset)` attaches the result to the agent. Because `auto` lets a call pause for approval, the app's event-stream loop must also answer paused calls.